Agentforce Vibes is Salesforce's own development environment, and Claude is the default coding model inside it. Anthropic's Salesforce case study, originally published Oct 26 2026, mentions this as a further engineering use of Claude, in addition to Salesforce making Claude Code the primary AI agent across its engineering organization.